**How a cost row is described in the Claude API's beta organization analytics**

The Claude API has a beta endpoint for organization analytics called "Get Cost By Dimension". A client reaches it with an HTTP GET request:

```
GET /v1/organizations/analytics/cost
```

The endpoint returns cost in USD across a date range, and it breaks that cost out by dimension. A dimension is an attribute along which cost is divided, so the breakdown is expressed as rows, each tied to particular dimension values.

Two object types describe a row from different angles. `BetaAnalyticsCostGroup` holds the dimension values that one cost row is broken out by. Those values include `cost_type` and `token_type`. The group therefore answers the question of which slice of cost a row stands for.

`BetaAnalyticsCostMetrics` answers the other question, which is how much that slice cost. The API reference defines it in one line: "The cost of one row."

Keeping the two objects apart makes a row easier to read. A developer who wants to know whether two rows concern the same `token_type` compares their `BetaAnalyticsCostGroup` values. A developer who wants to know which of the two rows cost more compares their `BetaAnalyticsCostMetrics`. Both types describe a single row, and both belong to the beta cost endpoint at `/v1/organizations/analytics/cost`.